**Q: I've built tool use before, where my backend ran the function itself. With MCP, when Claude asks for a tool, does my server still execute it?**

No, that responsibility moves. In an application based on the Model Context Protocol (MCP), executing tools is the MCP server's job, and your application server no longer runs them directly.

When Claude responds with a tool use request, your server recognizes that Claude wants a tool run. It then asks the MCP client, the component that communicates with MCP servers for you, to run that tool with the arguments Claude specified. The message to the client is essentially "Please run this tool with these args." The client passes this along to the MCP server as a `CallToolRequest`, and the execution results come back in a `CallToolResult`.